**Q: Paid for a full year of Claude Max up front. So I get twelve months of API credits as one lump to spend whenever I like?**

No. On annual plans, the included Claude API credits arrive monthly and expire monthly. For Max that is $100 USD each month, and whatever you leave unspent is gone when the month's credits expire, because there is no rollover.

The general rule for Claude Max, Ultra, and Team plans is that credits arrive each billing cycle, shortly after the plan payment is processed, and unused credits expire at the end of that cycle. You can't bank them for a larger job later. The expiry date of your current credits is shown under **Promotional credits** on the Billing page of the Claude Console.